Duplicates, orphans and one-sided records have no automatic fix, so no yes of any kind gets them applied in the Claude for Manufacturing plugin. When a user says "assume the same for everything else," that reaches only the fix classes they have already read in the current conversation, each with its rule, count and example rows; unseen classes are shown and asked about before anything happens. Afterward the skill reports each class it applied and its count, noting that verbatim values are retained for undoing. The plugin's `approval-gates.md` calls this case a blanket yes.